A marine biologist is about to spend weeks at a field station with no reliable internet. Before leaving, he wants to see which ready-made pipelines exist and take a copy of the RNA one with him.

The nf-core tools do both jobs. The installation guide of the nextflow-development skill in Anthropic's bio-research plugin lists them as optional and installs them with pip:

```bash
pip install nf-core
```

The guide names three useful commands:

```bash
nf-core list                    # Available pipelines
nf-core launch rnaseq           # Interactive parameter selection
nf-core download rnaseq -r 3.14.0  # Download for offline use
```

He would run `nf-core list` to see the available pipelines, then `nf-core download rnaseq -r 3.14.0` to fetch the rnaseq pipeline for offline use. When he wants to choose the pipeline's parameters interactively, `nf-core launch rnaseq` is the command.